Legacy ZDR (zero data retention) is inherited by new Claude Console workspaces: when an organization has it, new workspaces follow that setting. Once the organization accepts the Platform Zero Data Retention terms, the Covered Models named in those terms can be used in its ZDR workspaces. That applies to all of them, the default workspace included. A platform therefore must not send Covered Model requests for customers who aren't eligible for ZDR until those customers' workspace has 30-day retention.